**Q: For each probe or pod in an ASM device document, I put the serial number in `device identifier`. Correct?**

That is mistaken. In the ASM schema overview of the instrument-data-to-allotrope skill (Anthropic's bio-research plugin), `device identifier` is a logical name such as "Pod1", explicitly not the serial number. The `device document` is the array of sub-components inside the device system document of an Allotrope Simple Model (ASM) file, and each sub-component carries four fields:

- `device type`: a standardized type, e.g. "liquid handler probe head"
- `device identifier`: the logical name, e.g. "Pod1"
- `equipment serial number`: the component's serial
- `product manufacturer`: the component's vendor

The component's serial therefore belongs in `equipment serial number`.